The export zip file that Claude Desktop creates for a move to a new computer, in Claude for Government, is not encrypted. Keep it private. Copy it to the new computer only in a way that your organization allows, and delete every copy of it when you no longer need it. You produce this file by selecting Export on the Import and export page in Settings, which works if your organization allows moving data between computers.